**Preparing a custom verifier for a new signing key**

How a verifier handles a planned key change in the Access Transparency transparency log (beta) depends on how it stores trust. With a local copy of the key set, an unfamiliar key hash on a signature is the cue to fetch the set again. With pinned fingerprints, both the new fingerprint and the switch date must be in place before the switch. Anthropic gives at least 30 days of notice, posting the rotation under Published key fingerprints in its documentation.